**Two fixes for leftover reasoning in preserved turns**

Keeping recent messages verbatim after a threshold compaction summary (beta, Claude Messages API) leaves old reasoning blocks to deal with. The first fix is local: drop every block whose type is `thinking` or `redacted_thinking` from the kept assistant turn. The second moves the work to the server. Send the beta header `thinking-binding-controls-2026-08-01` and, among the thinking block binding settings, choose `prefix_mismatch_behavior: "drop_block"`. One restriction applies to that server-side choice: Claude Sonnet 5.5 and Claude Haiku 5.5 honor it only when thinking is configured as `{"type": "adaptive"}`.